**Archive vs. delete for a Managed Agents memory store: what's the actual difference?**

Deleting destroys the data, and archiving only freezes the store. In Claude Managed Agents, where memory stores are in beta, `DELETE /v1/memory_stores/{memory_store_id}` permanently removes the store together with every memory in it and every memory version (the immutable snapshots recorded on each change). The equivalents are `client.beta.memory_stores.delete()` in Python, `client.beta.memoryStores.delete()` in TypeScript, and `ant beta:memory-stores delete` on the CLI.

An archived store, by contrast, turns read-only and can't be attached to new sessions. Neither action is reversible: deletion is permanent, and there is no unarchive. Because versions go away with a deleted store, export any history you want to keep through the API first.